**What's the shortest way to let my Bedrock agent read and write its memory stores?**

Add the memory toolset to the `tools` array when you create the agent with the beta Claude Managed Agents endpoint on Amazon Bedrock, `POST /anthropic/v1/agents`. An entry that holds only the `type` is enough:

```json
{"tools": [{"type": "memory_toolset_20261030"}]}
```

This entry gives the agent the memory tools, which it uses to read and write the memory stores attached to its session. With nothing but `type`, every memory tool is enabled and carries the `always_allow` permission policy. The tools are still offered only when the session has a `memory_store` resource, and the writing tools need a store attached `read_write`.